**Q: How do I watch the handoffs while a multi-agent run is in progress, instead of waiting for the final answer?**

Follow the session event stream. In a Claude Managed Agents multiagent session (beta `managed-agents-2026-04-01`), a delegation from the orchestrator agent to a worker can be tracked live through three events: `thread_created`, `thread_message_sent` and `thread_message_received`. Threads are the unit to watch because, in the orchestrator pattern, each worker instance handles its sub-question in its own session thread. The Claude Cookbook notebook on that pattern, published July 2, 2026, follows a delegation with these events in a team where a frontier orchestrator briefs cheap search workers and collects their distilled findings.